**Compliance Access Keys and Admin API keys draw on one rate limit**

Compliance Access Keys do not each get their own allowance in the Claude Compliance API. They share a single budget of 600 requests per minute, which belongs to the parent organization, with the Admin API keys of every linked organization. That budget also spans all `/v1/compliance/*` endpoints, so moving calls to a different endpoint or creating another key leaves total throughput unchanged. To get a higher limit for an integration, contact your Anthropic representative.